Sales, marketing and strategy teams make decisions about which accounts to target, how large a market is and how to position against competitors. A listing in the Claude marketplace says its plugin helps these teams make such decisions in a data-driven way, answering complex business questions through agent-based automation. That claim comes from the listing for Phoenix by HG Insights.